Workload Authorization Grant (WAG), an open standard built on OAuth for agent access to tools and systems, had two different release stages in Anthropic's products as of December 8, 2026. In Claude Tag it was a public beta. In Claude Managed Agents it was a private beta that required requesting access, and it covered both hosted and self-hosted deployments.